**Q: My understanding is that marking an RFQ stale in customer-inquiry-intake doesn't close it or turn it into a no-bid. Is that right?**

That's right. The customer-inquiry-intake skill in the Claude for Manufacturing plugin states that "Stale is a visibility change, never a status change." When a customer goes quiet past the configured interval, the skill brings the inquiry back into view, but it does not cancel, decline, close or no-bid it on account of the silence. The inquiry stays open with its provisional score and its open questions intact. Whether to quote it or drop it remains the estimator's decision.